**An srt startup error on older Bun**

```
tlsTerminate needs Node, or Bun 1.4 or later (this is Bun 1.3.13)
```

An error like this one comes from `SandboxManager.initialize` in Anthropic Sandbox Runtime (srt), thrown before anything has been started. Bun's `http.Server` can serve a connection given through `emit('connection')` only from version 1.4, while Node's already does. Executables produced by `bun build --compile` stay on the Bun version that compiled them, so they have to be built with 1.4 or newer. The requirement applies only when `network.tlsTerminate` is set, and configurations without that option are unaffected on every runtime.